An engineering firm has an agent that checks bridge load calculations against a large cached set of reference tables. Quick checks read from the prompt cache reliably. After the hardest problems, where Claude reasons for a long time, the next request misses even though the developer changed nothing.

Timing is a likely cause. On the Claude API, tasks with long thinking, meaning extended reasoning before an answer, can outlast the 5-minute cache. When the follow-up arrives, the cached content may be gone.

The 1-hour cache duration fits this case, because it keeps cache hits across such tasks. The developer should use it for the long calculation jobs. It also helps to confirm that the thinking type, budget and top-level effort stayed the same between requests, since changes to those can cause misses of their own.